Whether you configured a base URL or left it to be built from the resource, one method tells you where a Foundry backend's requests go in the Claude API Java SDK release for API version `2026-10-21`. Expect the answer to finish with `/anthropic`. Since `getBaseUrl()` no longer exists on the class, the method to call is `baseUrl()` on `FoundryBackend`.

```java
// backend is a FoundryBackend
backend.baseUrl(); // ends in /anthropic
```